# Decision guide: which Agent SDK version do these optional fields need?

Several optional fields in TypeScript Agent SDK tool results exist only from a certain release. The SDK version tracks the Claude Code version that it bundles, so a feature that requires a given Claude Code version needs the SDK release with the same patch number or later.

| You want to | Field | Minimum version |
| - | - | - |
| Show the total number of results before pagination for `Grep` in `files_with_matches` mode | `GrepOutput.totalFiles` | Claude Code v2.1.208 |
| Show the total number of lines before pagination for `Grep` in `content` mode | `GrepOutput.totalLines` | Claude Code v2.1.210 |
| See that an artifact's full source didn't reach Claude | `WebFetchOutput.artifactRead.seeded` | Agent SDK v0.3.239 |
| Know that a message sent to Claude halted a search | `stoppedByMessage` on `GlobOutput` and `GrepOutput` | Claude Code v2.1.354 |

**If you page through search results,** v2.1.210 covers both totals. Each total belongs to one mode: `totalFiles` to the file list and `totalLines` to matched content.

**If messages can reach Claude during a search,** aim for v2.1.354. From that version `Glob` and `Grep` set `stoppedByMessage` to `true` when a message stopped them, which warns that the results may be incomplete.

**If only `seeded` is pushing you to upgrade,** your code doesn't depend on it. `seeded` sits inside `artifactRead`, beside `slug` (the artifact's name) and `ver` (the version recorded by the read, absent if none was recorded). `WebFetch` includes `artifactRead` only after Claude fetched an artifact that the session can publish to. Claude Code consults the record itself on resume, so that a later publish starts from the right version, and your application need not act on it.